Oren is writing a workflow that calls another repository's automation, and he is unsure how to refer to the version he wants. For the plugin marketplace CI actions in anthropics/claude-plugins-community (`validate-plugins`, `bump-plugin-shas` and `scan-plugins`), the rule is stated as a requirement: "Consumers MUST pin `uses:` to a commit SHA."

Oren's `uses:` line therefore has to reference a specific commit SHA. Guidance on SHA pinning is in `validate-plugins/RELEASING.md`, inside the repository's `.github/actions` directory. When he needs to know what values an action accepts and what it returns, he turns to that action's own README, which documents its inputs and outputs.

One further condition affects his plan. The README of anthropics/claude-plugins-community says that the repository is deprecated and that it will be archived and then deleted.